Data portability and exit, a category in the saas-msa-review skill of Anthropic's commercial-legal plugin (claude-for-legal repository), has Claude compare five elements with the team's playbook. They are export format (open/standard, proprietary-but-documented, "commercially reasonable"), export availability (self-serve anytime, on request during term, only at termination), days of post-termination access for export, export cost (free, T&M, per-GB or per-record), and deletion certification. Vendor retention of "anonymized" or "aggregated" derivatives counts as a material position: Claude confirms the team's stance and flags it either way.